**I thought backgrounding never interrupts anything. Why is Claude Code asking "Background this session?"**

Some work can't move into a background session, so your assumption holds only in part. A background session is a Claude Code conversation that keeps running with no terminal attached, managed from agent view (`claude agents`, in research preview). Work that can't make the move, such as a running monitor, stops when you background the session. A backgrounded subagent that owns a monitor stops along with that monitor.

Whenever such work is running, Claude Code shows the `Background this session?` dialog first. It gives you the chance to confirm before anything is stopped.